**The 20-agent limit in Claude Managed Agents**

The 20-agent limit caps how many unique saved agents one list in a `multiagent` block can name. It is counted per list in Claude Managed Agents (beta): `subagents.predefined_agents` holds up to 20, and `workflows.predefined_agents`, which supplies dynamic workflows, holds up to 20 of its own. The cap concerns distinct agents and not calls. An agent can call multiple copies of any one subagent, as long as the session stays within its thread limit. Both lists belong to the `multiagent_20261001` type, which Amazon Bedrock doesn't offer.